`client.user_profiles.retrieve()` in the Anthropic Python SDK fetches a customer's user profile, including its Enterprise Frontier Safeguards (EFS) approval state. Here `profile_id` holds the user profile ID that the platform stored with its customer record:

```python
client = anthropic.Anthropic()

profile = client.user_profiles.retrieve(profile_id)

print(profile.programs)
```

The value that decides the platform's next move is `programs.efs.status`, written `Programs.Efs.Status` in C# and Go. It is one of `pending`, `active` or `rejected`.